Cloud credentials in the `ant` CLI go to their own gateway and nowhere else: Google credentials to the Google Cloud gateway, AWS credentials to the Claude Platform on AWS gateway. As a consequence, setting `ANTHROPIC_BASE_URL` or passing `--base-url` has no effect under either configuration. Changing the gateway address takes a platform-specific setting. On AWS it is `--aws-base-url` or `ANTHROPIC_AWS_BASE_URL`, and on Google Cloud it is `--google-cloud-base-url` or `ANTHROPIC_GOOGLE_CLOUD_BASE_URL`.